**My agent reads untrusted input halfway through a run, and I'd like to tighten its permission rules at that point without restarting. Is that possible, and does it work in Python too?**

It is possible in the TypeScript Agent SDK only. The `Query` method `applyFlagSettings(settings)` changes settings on a running session without restarting the query, and it accepts any subset of the settings keys. It suits settings that have no dedicated setter, and tightening `permissions` after the agent reads untrusted input is a typical use. `setModel()` and `setPermissionMode()` are the dedicated setters for model and permission mode, and `applyFlagSettings()` is the general form.

The method is only available in streaming input mode, and `permissions` rules apply on the next turn. The Python SDK does not expose an equivalent method.